An identity engineer at a city water utility tidies up Claude for Government on a Friday and deletes what looks like a leftover entry. It was the tenant's only routing rule, the setting that decides which organization a person lands in at sign-in. Afterward the **Resume setup** banner is back on the tenant admin pages, although setup ended months ago. This is expected. The tenant setup wizard reads the live state of the tenant, so when something changes later, the banner reappears until the readiness checklist is satisfied again. She opens the wizard with the banner's button and adds a rule in the Routing step: **Anyone with email domain** and the domain under **If**, the organization under **Then place in**, then **Add rule**. It matters because a new person who matches no rule cannot sign in at all.